Two identical-looking jobs in a literature-review tool are closed one after the other. Both agents were waiting quietly for input, yet one closes cleanly and the other comes back with a 400 error. The developer suspects a flaky network and adds retries.

The likelier cause is an open workflow run. In Claude Managed Agents (beta), a session can be `idle` while a workflow run is still open, so `idle` alone doesn't mean the work is done. In that state, archiving or deleting the session might succeed or might return a 400 error.

The reliable sequence deals with the runs first. Send a `user.message` asking the agent to stop its runs, or wait until each run has ended. Once the session is `idle`, finish in Python with one of these calls:

```python
client.beta.sessions.archive(session.id)  # keeps history
client.beta.sessions.delete(session.id)   # permanent
```